**The object-identification prompt layout for the Claude Messages API**

The object-identification pattern in the Claude Cookbook vision notebook (published May 8, 2024) uses a single `user` message. Reference images come first, the target image comes last, and a closing text block labels the references in order and asks about the last image. With three pant images as references and `claude-opus-5-5` set as the model, Claude matched the last image to the Italian Melton Officer pants. In the Python SDK:

```python
import base64
from anthropic import Anthropic

client = Anthropic()
MODEL_NAME = "claude-opus-5-5"

def image_block(path):
    with open(path, "rb") as f:
        data = base64.b64encode(f.read()).decode("utf-8")
    return {"type": "image", "source": {"type": "base64", "media_type": "image/png", "data": data}}

message_list = [
    {
        "role": "user",
        "content": [
            image_block("wrinkle.png"),
            image_block("officer.png"),
            image_block("chinos.png"),
            image_block("officer_example.png"),
            {
                "type": "text",
                "text": "These pants are (in order) WRINKLE-RESISTANT DRESS PANT, ITALIAN MELTON OFFICER PANT, SLIM RAPID MOVEMENT CHINO. What pant is shown in the last image?",
            },
        ],
    }
]
response = client.messages.create(model=MODEL_NAME, max_tokens=2048, messages=message_list)
```